Turning off Enterprise Frontier Safeguards (EFS) for an end customer on Amazon Bedrock takes two steps, in order, and applies when the customer leaves EFS or loses approval. First, the platform sends that customer's Claude requests without a project. Second, it repeats the enrollment command with the opt-in disabled. Requests that keep naming the project afterward can fail with a 400 error. With EFS off, Amazon stores and reviews the customer's retained requests.

```bash
aws bedrock put-trusted-access-program-project-enrollment \
  --program-identifier anthropic-efs \
  --project-identifier "$PROJECT_ID" \
  --opt-in disabled \
  --region us-east-1
```